**Which billing document a Claude API customer gets**

How an organization pays for Claude API and Console usage decides what paperwork arrives. Paying in advance by buying usage credits, known as prepaid billing, produces a document for every purchase, and that document is the credit purchase receipt. Being billed under a paid usage contract instead produces a document at the end of each calendar month that totals the account's usage, and Anthropic calls that one a usage invoice.